**Q: Say Claude for Manufacturing can't get at our quality documents or our NCR form. Does the report come out wrong, or does it tell us?**

It tells you in both cases. The `ncr-writeup` skill searches prior nonconformance reports (NCRs) and CAPAs (corrective and preventive actions) to see whether a problem has recurred. If the quality document library is unavailable, it records `no_searchable_history`, and the nonconformance is never presented as a first occurrence.

If the plant's or the customer's controlled template is unavailable, the skill uses a neutral NCR structure and flags that the controlled template was not available. That neutral structure still covers the skill's four questions: what was found, against which requirement, how many parts, and where they physically are.